**I'd rather not write retry logic. Can the API itself reroute a request that Claude Opus 5.6 declines?**

Server-side fallback does that. It's in beta and available on supported platforms. Send the `server-side-fallback-2026-07-01` beta header and set the `fallbacks` parameter, which is spelled `Fallbacks` in C# and Go.

The parameter takes one of two forms. You can give a list drawn from the permitted models for Claude Opus 5.6: `claude-opus-5-5`, `claude-opus-5`, and `claude-opus-4-8`. Or you can pass `"default"`, in which case the category of the refusal determines which model gets the request. Not every category necessarily has a default model, and where there's none, the refusal stands. Keep your check for `stop_reason: "refusal"` to cover that case.